If a customer already has one step of a shopping plan taken care of, that step is labeled covered and gets neither a search nor a purchase. Every other step has a search of its own, and those searches go out together in a single round. The plan also records the number that quantities were sized for, drawn from framing facts such as who is involved. These are the Fill it instructions for Claude in `planning-goals`, a skill of the shopping agent in Anthropic's anthropics/commerce-agents repository.